Once a month, Samir cuts a release of his open-source charting library, following a twelve-step checklist. He stored the checklist with his other Claude Code project instructions, and now it occupies context during every bug fix and code review.

The checklist is in the wrong mechanism. Rules, the markdown files in `.claude/rules/`, load into Claude Code's context either every session or when matching files are opened. That suits conventions Claude should hold routinely, but a monthly procedure doesn't need to be present all the time.

Task-specific instructions belong in a skill. Claude Code loads a skill only when you invoke it or when Claude determines it is relevant to your prompt. Samir moves the release checklist into a skill and leaves his everyday style and testing conventions as rules.